An HTTP 412 shows up in the logs of a machine that runs jobs for Oleg's research computing team, just after it tried to report that it was still working. In the Claude API's beta Environments Work endpoints, status 412 goes with this error code:

```
error_code: "heartbeat_precondition_failed"
```

It means that `expected_last_heartbeat` does not match the heartbeat stored on the server, so another worker may hold the lease on that work item. The mismatch makes a second worker a possibility and does not prove it. To learn more, Oleg reads the error's `details` field, a `BetaHeartbeatPreconditionFailedErrorDetails` object, whose `current_state` shows the lease as the server holds it.